Omar, a student writing his first Model Context Protocol (MCP) client, has fetched a document from the server describing how it is protected. He is unsure which machine to contact next.

The flow in MCP proposal SEP-985 (created 2025-07-16) involves two servers. The MCP server acts as the resource server, and the document it returned is the protected resource metadata, which contains the authorization server URL. The client validates that metadata, builds the authorization server metadata URL, and then sends this request to the authorization server, not to the MCP server:

```
GET /.well-known/oauth-authorization-server
```

The reply is the authorization server metadata, after which the OAuth 2.1 authorization flow takes place. This step is the same whether Omar found the resource metadata through the `WWW-Authenticate` header or through `/.well-known/oauth-protected-resource`. Because SEP-985 is a Final, historical record, he confirms details in the current MCP specification.